**Supplying a Claude API credential to a Java application from outside the code**

A command line may be visible to other people who use the same machine, so a secret typed there can be exposed. For that reason, an application built on the Anthropic Java SDK should receive an externally set credential through the environment, not through a `-D` system property flag. Put an API key in `ANTHROPIC_API_KEY` or an access token in `ANTHROPIC_AUTH_TOKEN`, then let the client pick it up:

```java
import com.anthropic.client.AnthropicClient;
import com.anthropic.client.okhttp.AnthropicOkHttpClient;

AnthropicClient client = AnthropicOkHttpClient.fromEnv();
```